`/effort` in the dispatch input of Claude Code's agent view sets the effort level for background sessions dispatched afterward. It takes one of five values: `low`, `medium`, `high`, `xhigh`, or `max`, as in `/effort high`. It requires Claude Code v2.1.299 or later, and agent view is in research preview. The input rejects `/effort ultracode`. For sessions that start in ultracode, launch agent view from the shell with the flag:

```bash
claude agents --effort ultracode
```